**Q: I've worked with plenty of REST APIs, so I assume that changing a workspace on the Claude platform is a PATCH or PUT to its URL. Is that right?**

No, the method is POST. In the Claude platform Workspaces API, the Update Workspace operation is a POST request to the workspace's own path, and the Get Workspace operation is a GET request to that same path:

```
GET  /v1/organizations/workspaces/{workspace_id}
POST /v1/organizations/workspaces/{workspace_id}
```

Replace `{workspace_id}` with the ID of the workspace that you want to retrieve or update. Take care to include the ID when updating, because a POST to `/v1/organizations/workspaces` without it is the Create Workspace operation.